**Claude Haiku 5.5 against three larger-priced models**

In a comparison of base prices per million tokens (MTok), Claude Haiku 5.5 is the least expensive of these four models:

| Model | Input / output per MTok |
| :--- | :--- |
| Claude Haiku 5.5 | From $0.10 / $0.50 |
| Claude Sonnet 5.6 | $2 / $10 |
| Claude Opus 5.6 | $4 / $20 |
| Claude Fable 5.2 | $8 / $40 |

All four provide a 1M token context window and 128K max output on the synchronous Messages API. The "from" price covers prompts up to 100,000 tokens.